**Rule for batches: leave `fallbacks` out**

`fallbacks` configures server-side fallback, the Claude API beta that retries a refused request on another model, and it has no place in a batch. The penalty isn't limited to the request that carries it. A single request with the field causes the API to reject the entire batch with a 400 `invalid_request_error`. Delete the field from every request, submit the batch, and deal with any refused batch requests by retrying them.